Porting an e-sports bracket organizer from the Messages API to Managed Agents goes smoothly until one line: the old code gave Claude 12,000 tokens to reason about seeding, and the developer can't find where that number goes in the agent's setup.

There is no place for it. A thinking budget, the `budget_tokens` value of extended thinking, can be set only on the Messages API. With Managed Agents, the developer sets effort on the agent's model instead.

What happens underneath depends on the model. On Claude 4.5 models, Managed Agents turns on manual thinking itself with a fixed budget that can't be changed. On newer models it uses adaptive thinking. The 12,000 figure is simply dropped from the port. Extended thinking is deprecated in any case, and Claude 4.7 and later models reject it with a 400 error.